**Q: An httpx read timeout dropped my stream for a bit, and my transcript now has a hole where the agent's reply should be. Is that data gone? (Claude Managed Agents beta, Python.)**

It is gone from the stream, but the session's event history has it. The Server-Sent Events (SSE) stream has no replay: after a drop, whether from an httpx read timeout or a network blip, the new connection carries only events emitted after it opened. Fetch the history to fill the hole:

```python
history = client.beta.sessions.events.list(session_id=session_id)
```

Reopen the stream before making this call, and deduplicate the two by event ID. Live preview events (`event_start` and `event_delta`) are never persisted, so missed deltas cannot be recovered, though the buffered `agent.message` comes back complete.